Financial data often sits in fragmented systems that don't talk to each other, which makes a customer's full financial picture harder to see. Software that can take in information from unrelated sources and work with transaction records, market data and regulatory documents fits that setting. Anthropic assigns these abilities to AI agents, meaning autonomous systems that run long, context-heavy tasks with little or no intervention, in place of generative AI tools needing constant human input and oversight. The argument comes from its article "Building AI agents for financial services" (October 30, 2025).